**Once IT switches our config away from the Salesforce beta, my existing Salesforce plugin in Claude Desktop just keeps working, doesn't it?**

It won't. The beta's plugin stops working once your admin changes the marketplace entry and the MCP server entry, so every user has to install and connect the new Salesforce plugin.

Open **Plugins** in Claude Desktop, find the section with your marketplace's name, select the Salesforce plugin, and click **Add**. Then return to **Plugins**, click **Add** next to **salesforce** under **From your organization**, and sign in to Salesforce in the browser. Admins who want the plugin installed on every device without user action can set the marketplace ref to a full 40-character commit SHA and the installation preference to `auto_install`.